**Q: Two contractors finished up and I removed their Claude Team seats. Will part of our API credit get clawed back now, or does the drop come later?**

Later. Seats you remove from a Claude Team plan stay on the plan until it renews, so the pooled monthly Claude API credit might be lower after that renewal.

The size of the drop depends on seat type and on the $500 USD cap. Standard seats contribute $20 USD each and Premium seats $100 USD each. Going from four Premium seats to two takes the pool from $400 USD to $200 USD. Going from seven Premium seats to five changes nothing, since both counts yield the capped $500 USD.